**How far do token counting's data handling terms reach?**

*Experienced with the Messages API, less so with the fine print. When token counting is called "eligible," is that a statement about several Claude API routes?*

It concerns a single route: `/v1/messages/count_tokens`, the endpoint that counts tokens before you send a request. Two statuses attach to it. For HIPAA readiness it is Eligible. For zero data retention it is also Eligible, with restrictions that apply to Covered Models.

With the Anthropic Python SDK, a token count looks like this:

```python
import anthropic

client = anthropic.Anthropic()

response = client.messages.count_tokens(
    model="claude-opus-5-6",
    messages=[{"role": "user", "content": "Can you write a formal proof?"}],
)
print(response.json())
```

Token counting's statuses name no other endpoint, so look up message creation on its own terms.